**How far back spend-cap changes can be traced in the Claude apps gateway**

With default settings, an admin can look back 365 days to learn who altered a spend cap in the Claude apps gateway. Older entries fall outside the retention window, which a sweep applies every hour. To keep the history of changes for a longer or shorter time, adjust `admin.audit_retention_days`. This history, called the mutation trail, is stored in the gateway's `admin_audit` table.